**Questions and Answers: Viewing and Annotating with Nutrient PDF Editor**

*Where does the PDF appear when the Nutrient PDF Editor plugin is in use?*
It appears in the Claude conversation. The plugin's Claude marketplace listing says that its viewer, the Nutrient Web Viewer, renders inside the chat, so that the user and Claude have the same view of the document.

*Which tools relate to that view?*
Of the plugin's 16 tools, two are named for the view state: `get_view_state` and `set_view_state`. Two more, `open_document` and `close_document`, handle opening and closing a PDF.

*What is available for annotations?*
Five tools cover them: `create_annotation`, `read_annotations`, `update_annotation`, `delete_annotation` and `apply_annotations`. By their names, they add an annotation, read annotations, change one, remove one and apply annotations.

*Is the plugin limited to annotation?*
No. The listing presents Nutrient PDF Editor as a way to highlight, fill forms in, redact, review and view PDFs directly from Claude, in addition to annotating them.

*What happens to the file after a change is made?*
According to the listing, each edit is saved straight back to the file on the user's own machine, and the user can remain in the chat while that takes place.